# Exercises: paused, disabled or failing?

Each problem concerns a Claude Enterprise organization whose Inference hooks ask an AI security server for a verdict before Claude processes a request.

**Problem 1.** An Owner turns **Enforce verdicts** off at 09:00, and the server logs one more request 20 seconds later. Is something wrong?

*Solution.* No. Checks stop within about a minute, and requests in flight complete under the old setting.

**Problem 2.** The maintenance ends and the server is healthy by 09:30. When does inspection restart?

*Solution.* Only when someone turns **Enforce verdicts** on. Automatic recovery covers circuit breaker trips (halts caused by sustained server failures) and never a pause that an administrator chose.

**Problem 3.** Another Owner wants checks stopped but plans to edit custom headers meanwhile. Which switch fits?

*Solution.* **Enforce verdicts**, because the settings page remains available. Turning off **Allow for your organization** in **Data and privacy** also stops all checks, but the Inference hooks settings become unavailable until it is back on. The headers, endpoint configuration and signing secret are retained in both cases.

**Problem 4.** Nobody pauses anything. **Enforce verdicts** is on, **Mode** is **Allow the request**, the breaker has not tripped, and three requests proceed without verdicts. The first call ran out of time, the second hit a different problem reaching the server, and the third failed on Anthropic's side. What reasons does the Activity Feed show?

*Solution.* In order: `endpoint_timeout`, `endpoint_error` and `internal_error`. Under **Block the request** or **Shadow mode**, these failures would not be recorded one by one.